**`structuredContent` in an MCP tool result**

`structuredContent` is the field of a tool result that carries structured data, and the Node/TypeScript guide in Anthropic's mcp-builder skill labels it the "Modern pattern for structured data". The guide covers v1 of `@modelcontextprotocol/sdk`. In its sample search handler, `structuredContent` holds the `output` object and is returned next to `content`, an array with one text item holding the formatted representation, `textContent`.

```typescript
return {
  content: [{ type: "text", text: textContent }],
  structuredContent: output // Modern pattern for structured data
};
```